Oskar notices that Claude sometimes stops for permission while editing his studio's brand files and sometimes saves straight away. The files are a design system, the brand folder he added on his computer in Claude Desktop on third-party (3P), which Claude can change on request in 20.10192.0 or later. Whether it asks depends on where he works and on versions:

- In **Manual** mode, Claude asks before the task's first save to the design system.
- In Claude Desktop 20.24353.0 or later, it also asks at every later save until he chooses **Allow for this task**.
- In a chat, Claude saves without asking.
- A design system added before Claude Desktop 20.10192.0 is the exception: Claude asks before each save, chats included.

For a long round of edits in a task, choosing **Allow for this task** ends the repeated prompts.